**As I understand it, if nobody picks a model for Claude in our Slack setup at any level, it just falls back to a default. Is that what Anthropic's Terraform provider says?**

Correct. In the `anthropic_beta_claude_tag_slack_workspace` data source, `settings.model` is the model Claude uses, and when no settings level sets it, Claude uses the product's default model. When one or more levels do set it, the nearest settings level decides.

The value is a read-only string that can take two forms: a model identifier, or the name of a model line. Configuration that reads `settings.model` may receive either form.